**Q: I've run marketing for years and my sense is that fixing the leakiest funnel stage usually beats launching another campaign. Does Anthropic's growth-pulse skill take the same view?**

It does. The gotchas file for growth-pulse, a skill in Anthropic's small-business plugin, says the funnel stage that loses the most is usually the highest-value finding available, and that it is almost always cheaper to fix than any new campaign.

The file also explains why the finding gets missed: it isn't a headline number, so it tends to be buried. Its example of the mistake is a report that leads with revenue and channel mix, then mentions stage conversion in a bullet halfway down. The file lists this failure under the name "burying the funnel drop-off."